`tool_use_result` is the field through which Claude Code hands a tool's structured output to a Claude Agent SDK application. It sits on the user message that carries the tool's `tool_result` block, not on the assistant message that made the call. For `TaskCreate`, for instance, it holds the created task and its assigned ID. This TypeScript fragment runs inside the loop over `query()`:

```typescript
if (message.type === "user" && Array.isArray(message.message.content)) {
  for (const block of message.message.content) {
    if (block.type === "tool_result") console.log(block.tool_use_id, message.tool_use_result);
  }
}
```